**Enterprise Admin Console for Desktop 3P**

The Enterprise Admin Console for Desktop 3P, found under **Organization settings** on claude.ai, lets an organization manage Claude Desktop on third-party (3P) mode, where inference goes through a customer-configured provider. It is an alternative to authoring the configuration in MDM (mobile device management) or hosting the organization's own bootstrap server. Anthropic hosts the console, and using it is subject to Anthropic's Commercial Terms of Service.